If a Managed Agents (beta) session has to run on version 2 of an agent even though later versions exist, session create needs to be told the version number. A plain agent ID string cannot express that, because it always means the latest version. The pinned reference can: an object whose `type` is `"agent"`, with `id` and `version` beside it. Neither form overrides any of the saved agent's fields.

```typescript
// TypeScript: `agent` for client.beta.sessions.create
const agent = { type: "agent", id: "agent_abc123", version: 2 };
```